Two long random-looking strings sit in a ticket handed to Kwame, a support engineer at an education company, with the note "retire this one". Nobody labelled which string is the container and which is the entry inside it.

The example response of the Claude API's beta Archive a Credential endpoint gives him a clue. There, the credential object's `type` is `"vault_credential"`, its `id` starts with `vcrd_`, and its `vault_id` starts with `vlt_`:

```json
{
  "id": "vcrd_011CZkZEMt8gZan2iYPQfSkw",
  "type": "vault_credential",
  "vault_id": "vlt_011CZkZDLs7fYzm1hXNPeRjv"
}
```

This excerpt shows three of the response's fields. Going by that example, Kwame treats the string beginning `vlt_` as the vault's identifier and the one beginning `vcrd_` as the credential's identifier. He places them in that order in `POST /v1/vaults/{vault_id}/credentials/{credential_id}/archive`.